**Re-pulling August activities gives me blank document names**

*I re-ran a Compliance API Activity Feed export for August 2026 and the project document names are missing, though my first export had them. Did I break my query?*

Your query is probably fine. On September 24, 2026, the Activity Feed stopped returning file names, project document names, and artifact titles, and this covered activities recorded before that date too. The `filename` and `title` fields on file, project document, and artifact activities became always empty or omitted, whatever the age of the activity.

The names can still be looked up by the ID on each activity. That lookup takes a Compliance Access Key with the `read:compliance_user_data` scope.